**Give me a number. How many Agent Skills can be active at the same time before things get unreliable?**

You find that number by measuring. Take your organization's evaluation suite, the representative queries written for each Skill, and use it to check recall accuracy: how reliably Claude selects the Skill a query calls for. Add a Skill, measure, and repeat. When performance degrades, stop adding. Growth can hurt because every active Skill's name and description sits in the system prompt competing with the others for attention. The Claude API separately enforces a maximum of 20 Skills per request, so your measured limit has to fit within that cap as well.